**Sending a custom share source with the Zoom Video SDK for Linux**

When an application wants to share content from its own custom source, two steps are involved, as shown in the Zoom plugin's singleton-hierarchy guide (partner-built, in anthropics/knowledge-work-plugins). First, create an object of type `IZoomVideoSDKShareSource`; the example names its class `MyShareSource`. Second, hand that object to the Share Helper, which comes from the SDK object's `getShareHelper()`, through the method `startSharingExternalSource(source)`.

```cpp
IZoomVideoSDKShareSource* source = new MyShareSource();
video_sdk_obj->getShareHelper()->startSharingExternalSource(source);
```